A marketing coordinator has to produce a recurring report with Claude but is never sure what details to type when she starts the workflow. Her manager has a separate wish: that the workspace look like it belongs to their company.

Two changes in Anthropic's Cowork update of February 24, 2026 speak to them. On the user side, slash commands began launching with structured forms. When the coordinator runs a workflow such as "generate report" or "dashboard," she gets a form, and Anthropic says the experience "feels as intuitive as filling out a brief."

For the manager, Cowork gained company branding throughout, including a redesigned home experience tailored to the organization. Anthropic made the user experience updates for plugins available to all Cowork users, while company branding was something that Team and Enterprise admins could access.